**Setting my own HTTP client in Python, TypeScript and C#**

*New here. I have an HTTP client already configured the way I want it. Can the Anthropic SDK use mine, and at what point do I hand it over? We have Python, TypeScript and C# projects.*

All three SDKs let you replace the HTTP client, the component that actually sends requests, and you set it when you create the Anthropic client. Only the name of the setting differs:

- Python: `http_client`
- TypeScript: `fetch`
- C#: `HttpClient`

Any middleware you registered keeps running, since a request reaches your HTTP client after each middleware has executed its "before" code. If you add a Ruby project later, expect a difference: `Anthropic::Client.new` takes a `proxy` option instead.